**Starting an MCP Inspector load test in each client**

An MCP Inspector load test, which calls a server's tool repeatedly and concurrently, is started differently in each of three clients. The web client has a **Load test** button on a tool, on the Tools screen. The CLI takes `--method tools/call --load`, and in that mode it connects, runs and disconnects. With mcpdo, `tools/call --load` is issued against an open connection, and the run takes place inside the daemon.